Claude Managed Agents sessions run in the cloud. Jess Yan, the product's product manager, says in "Product development in the agentic era" that this lets her walk away and come back to find the work done. She adds that processes that could never scale, because every launch has its own quirks, are now easy to automate using Managed Agents.